A weekly scheduled deployment in Claude Managed Agents (beta header `managed-agents-2026-04-01`) can turn up archived on the day its cron expression fires, with no new session and no deployment run to explain it. This pattern fits an agent that was removed earlier in the week, since the missing agent is noticed only when the next scheduled trigger arrives. The cause is agent deletion, which differs from agent archiving, where the deployment is archived in the same operation.